**The life of a Claude Tag channel removal, stage by stage**

Removing a Slack channel through the Claude Tag API (beta, Claude Enterprise organizations only) is a single irreversible request, but its effects arrive in stages.

**Confirmation.** A successful Remove Slack Channel request returns an object whose `type` is `slack_channel_deleted`. The channel's `slch_` ID appears twice, under `slack_channel_id` and under `id`:

```json
{
  "type": "slack_channel_deleted",
  "slack_channel_id": "slch_011CZkZmRt4vNq8sHbYw2KdX",
  "id": "slch_011CZkZmRt4vNq8sHbYw2KdX"
}
```

**Immediate effects.** The channel's stored settings and its Bundle attachments are gone at once. The Bundles themselves and their contents are not deleted. From this point, any request that uses the channel's ID gets `404`.

**Background deletion.** Everything else that removal covers is deleted in the background. That includes configuration invisible to the API, such as the channel's own lists of plugins, skills, and channel managers. It also includes the channel's sessions and transcripts, with running sessions among them; its memory, meaning what Claude keeps about the channel between sessions; its routines, which are scheduled tasks; and the artifacts published from it. Some data can remain, for example workspace notes that Claude saved from the channel.

**Afterward.** With no settings of its own, the channel inherits whether Claude is on, for instance from its Slack workspace. Removal leaves that inherited value as it was. When the value is off, Claude remains off in the channel. When it is on, Claude answers the next time someone mentions it, and that mention sets the channel up again. The new setup has a new ID, carries no settings of its own, and contains none of the memory that was deleted.